After upgrading an agent that talks to MCP servers, a developer might see 400 errors from Claude Sonnet 5.6 for two unrelated reasons. One possibility is a server name that Claude Sonnet 5.5 tolerated and the newer model rejects. The other is a Messages API error saying "bound to a different conversation," which can appear when a server's list of tools differs from what preceded a thinking block being returned. Both risks apply to applications built on the Claude API's MCP connector, so both names and tool-list stability deserve attention.